**Q: I bumped the `anthropic` Python package by one minor version. My app runs exactly as it did before, but my type checker is now complaining. Is that a versioning bug?**

It falls within the stated versioning policy. The Anthropic Python SDK generally follows Semantic Versioning (SemVer), under which incompatible changes normally wait for a major version. One listed exception covers changes that only affect static types, meaning the type information that a checker reads without running your code. As long as runtime behavior doesn't break, such a change may be released as a minor version even though it is backward incompatible at the type level. Your symptoms fit that exception: the program still works, and the new errors appear only in static analysis.